**Q: Do I need pass/fail criteria written before the first eval run of my Agent Skill? Coming from TDD, I assume the checks come first.**

For Agent Skills evals, the order is reversed. When you first write test cases, define only the prompts and the expected outputs. An expected output is a human-readable description of success, such as "A cleaned CSV with missing emails handled, plus a count of how many were missing."

The specific pass/fail checks are called assertions, and you add them after you see what the first run produces. You often don't know what good output looks like until the skill has run. So write prompts and expected outputs, run them, inspect the results, then write assertions.